Getting a new entity's on-chain wallets and/or exchange accounts into TRES comes first in a full onboarding. The user is walked through adding them by the tres-wallets-upload skill, and after they are created Claude confirms how many there are before continuing. This opening stage, called Upload Wallets, is the first of the 8 steps in tres-onboarding, a skill of the TRES Finance plugin for Claude Code.